**What a memory listing tells you about each entry**

A listed entry from a memory store carries identifiers (`id`, `memory_store_id`, `memory_version_id`), a location (`path`), content details (`content`, `content_sha256`, `content_size_bytes`), timestamps (`created_at`, `updated_at`) and a `type`, which is either `memory` or `memory_prefix`. All ten fields are read-only. Together they form the nested schema of each element in the `items` list of `anthropic_beta_bedrock_memories`, a data source in the Anthropic Terraform provider.